**Q: I assume srt's automatic profile-grant refresh on Windows can run while another sandbox session is open. Correct?**

No. When `initialize()` in Anthropic Sandbox Runtime's Windows support (alpha) re-runs the profile grant, meaning the recorded read access to your per-user tool directories, it needs no other sandbox session or command to be running. If one is, it rejects with `profile_grant_blocked_by_session`. More generally, any refresh that does not finish, whether it fails, times out or is blocked by another session, makes `initialize()` reject with a typed error. Changes you made on disk since the grant was recorded are handled: a recorded object that no longer exists is simply dropped, and one that has moved has its entry taken off at its current location.